**Four assumptions about self-hosted Claude Managed Agents, checked**

In self-hosted Claude Managed Agents, you host the service (the API, the agent loop, and storage for agents, sessions, and session history) along with the sandboxes where tools run. The model runs at Anthropic or at a provider that you choose.

*"Conversations stay inside our network."* This is false. Your deployment stores session history, but every model call sends the conversation up to that point to the inference provider. Unless you configure another provider, the recipient is the Claude API.

*"The provider sees the chat messages but nothing from the tools."* This is also false. Tool inputs and tool results are part of the conversation that the server transmits. If the agent's shell tool prints a file's contents in your sandbox, that output is a tool result, and it travels with later model calls. Calls to the Claude API carry three identifiers as well: the ID of the session, the ID of that session's agent, and the ID of that session's environment.

*"Each worker needs a key for the model provider."* Workers take work from the server and run shell and file tools. The server is the component that calls the model, and it holds the inference credential that authenticates those calls. Neither workers nor applications require that credential.

*"Running the server ourselves means no license terms apply."* The server software comes under a named license, the "Software License Agreement: Claude Managed Agents Server". Its text is at https://www.anthropic.com/legal/self-hosted-managed-agents-license.